**Style guide: wording report lines from Compliance API effective settings**

A report built on the Claude Compliance API's effective organization settings endpoint should say only what each row supports. The endpoint returns enforced values for one linked organization as rows of `name`, `type` and `value`. Use these wordings.

**Retention.** `data_retention_periods` has type `data_retention`. For the value `{"chat": {"type": "fixed", "timescale": "day", "duration": 90}}`, write "chat retention is a fixed 90 days". Take the unit from `timescale` instead of assuming it.

**Redaction.** `content_redaction_enabled` is a `boolean` row. For `true`, write "content redaction is in force".

**IP allowlist.** Two rows describe it. Quote the ranges from `ip_allowlist_ip_ranges`, a `string_list` such as `["10.0.0.0/8", "203.0.113.0/24"]`. For `ip_allowlist_enabled: true`, write "the allowlist is on with at least one active range". For `false`, write "the allowlist is not in force". Avoid "the administrator turned it off", because an allowlist that is on with no active range also fails to report `true`.

**Provisioning.** `sso_provisioning_mode` shows a configured SCIM (System for Cross-domain Identity Management) mode only while directory sync is enabled. If no SCIM mode appears, do not write "SCIM was never configured".

**Code execution egress.** For `code_execution_network_egress_enabled: false`, write "network egress is not in force". The row reads `false` any time code execution is off, so it does not by itself reveal the stored egress choice.

**Rows that are missing.** Write "not controllable by this organization's administrators", never "off" or "disabled". A setting is dropped from the list when Anthropic policy controls it or when the organization does not have it available. Since the rows differ between organizations, the report template must not expect a fixed set.